**Budget hit on Friday, raised on Monday**

Consider a Claude Managed Agents session (beta) that reaches its budget on Friday evening, pausing a workflow run, and gets a higher budget on Monday morning. Under the default 24-hour lifetime there is nothing left to resume, because time counted against the run throughout the weekend. Had the agent set its own lifetime, the client couldn't have read it from any event. A run that expires this way, while paused, ends with `timeout_error`.